The operator of a radio station's playlist builder wants to remove a tool from an agent that is busy assembling tonight's show. The developer asks how to make it pause long enough for the change.

On Claude Managed Agents (beta), an agent update needs an `idle` session. For a session that is `running`, send a `user.interrupt` event by itself, wait until the status becomes `idle`, and then update. Two cautions apply. First, the interrupt leaves any open workflow run in place, and an open run still makes the update return a 400 error. Second, a session with async tools can show `running` while the agent is doing nothing but waiting. Interrupting at that point ends the work that the agent was waiting for, so a slow catalog lookup started through an async tool would be cut off.